**Choosing a layout for slash commands in a new Claude Code plugin**

Authors of new Claude Code plugins should prefer the `skills/` directory, writing `skills/<name>/SKILL.md`, according to Anthropic's example-plugin README in claude-plugins-official. An older arrangement also exists, which loads in exactly the same way and differs solely in how the files are laid out. Anyone who needs to see it can look at `commands/example-command.md`, which example-plugin keeps as a reference. That older arrangement is the legacy `commands/*.md` format.